Dana, a product analyst, asks an agent for a market summary, reads it, lists what is missing and prompts again, three or four times per document. Most of her notes are the same every round.

Outcomes in Claude Managed Agents (beta) automates that review. A separate grader agent checks the writer agent's work against her rubric and sends failures back for revision. She starts the loop by sending a `user.define_outcome` event to an existing session. In the Python SDK, where `client` is `anthropic.Anthropic()` and `session` came from `client.beta.sessions.create`:

```python
BETAS = ["managed-agents-2026-04-01"]
TASK = "Write a market summary and save it to /mnt/session/outputs/brief.md."
RUBRIC = "Open /mnt/session/outputs/brief.md and confirm it states a market size in dollars."

client.beta.sessions.events.send(
    session.id,
    betas=BETAS,
    events=[
        {
            "type": "user.define_outcome",
            "description": TASK,
            "rubric": {"type": "text", "content": RUBRIC},
            "max_iterations": 5,
        },
    ],
)
```

The `max_iterations` value caps how many times the loop runs.